To keep Claude Code and Claude Desktop on third-party (3P) from reading the `$5` in `$5,000` as an argument placeholder, a skill author has two ways to write the amount in the instructions under the `SKILL.md` frontmatter. Dropping the dollar sign gives `USD 5,000`, with the side effect that Claude's output may say USD as well. Alternatively, the author keeps the dollar sign and puts a backslash before it, which both products strip out. The backslash must not go in the skill's `description`; below the frontmatter it looks like this:

```markdown
\$5,000
```